One revision of a trivia-app prompt jumped to a near-perfect score, and the developer suspects that some test answers slipped into its examples. He wants to keep the round in the results, with a visible caution so that nobody celebrates early. Renaming it "v3 DO NOT TRUST" was his first idea.

Claude's hillclimb eval report offers a dedicated flag. A `Variant` in the hillclimb/v2 `state.json` represents one tested version, and it accepts an optional `suspicious` object with a single string field, `note`. When it is set, the renderer that builds `report.html` shows a WARNING badge with a tooltip.

```json
{
  "id": "v3",
  "target": "system_prompt",
  "suspicious": { "note": "Prompt examples may overlap with test questions." }
}
```

The variant keeps its normal `id`, and the doubt is recorded in the same object as the rest of its details.